# How to set up the Zoom Video SDK in a React Native app

The Zoom plugin, a partner-built Claude plugin in Anthropic's knowledge-work-plugins GitHub repository, includes a setup guide for using the Zoom Video SDK from React Native. These steps follow that guide from installation to the security baseline.

**Install the wrapper.** The React Native wrapper for the Video SDK is an npm package:

```bash
npm install @zoom/react-native-videosdk
```

**Wrap the app in the provider.** The `App` component goes inside `ZoomVideoSdkProvider`, which takes a `config` object:

```tsx
<ZoomVideoSdkProvider
  config={{
    domain: 'zoom.us',
    enableLog: true,
    appGroupId: '<ios-app-group-if-needed>',
  }}
>
  <App />
</ZoomVideoSdkProvider>
```

The guide's example sets `domain` to `'zoom.us'` and `enableLog` to `true`. The `appGroupId` value is an iOS app group, supplied if the app needs one.

**Meet the platform baseline.** The guide lists three requirements. The Android and iOS native prerequisites are configured according to the package docs. The React Native version and toolchain must be compatible with the wrapper version. A backend endpoint that signs JWTs (JSON Web Tokens) must be implemented before the app joins a session.

**Apply the security baseline.** The guide's security rules relate to that backend. The Video SDK secret is kept out of the mobile app. JWTs should be short-lived and issued per session or user context. Incoming session inputs are validated on the server.